A finance manager at a retail chain notes that the company has already committed spending with Anthropic, and the security team now wants a supply chain security product. He asks whether the existing commitment can cover any of the new purchase.

Chainguard is available through Claude Marketplace, and eligible customers can put a portion of their Anthropic commitment toward buying it. Two conditions matter for his budget. The option depends on eligibility, so he cannot assume it applies to his company, and what may be applied is a portion of the Anthropic commitment. The Chainguard listing invites organizations to "Contact our team to find the right path for your organization," and that is his next step before he records the purchase against the commitment.